Yuki, a technical program manager, spends longer editing the drafted cloud cost report than it took to generate. She rearranges sections into her team's usual layout, rewrites the tone, and rechecks every finding equally because nothing signals which ones are shaky.

Claude Cowork gives her two ways to get a better draft. First, she can drop an example she likes into the working folder, the folder Claude has access to for the task. Claude then matches the structure and voice of that example. A past report her director praised would serve.

Second, she can add this phrase to the prompt:

```
flag anything you're not confident about
```

With uncertain points marked, Yuki knows where to look first when she reviews the draft.